Measuring every other change once is a stage of a measured latency search on a Claude API workload, a staged process that weighs many speed changes on the project's eval. After model, effort and thinking have been swept together, each remaining lever in the plan receives a single measurement. The comparison is always with the baseline, meaning the current setup, and never with the set of changes kept up to that point. With the reference fixed this way, a lever's verdict does not depend on whether it was tested early or late.